**A spend figure that looks a hundred times too large**

Kofi's billing widget alarms a colleague by reporting thousands of dollars spent this period. The widget, built on the TypeScript Agent SDK, prints `used_credits` with a dollar sign in front of it.

That field belongs to `SDKUsageReport.rate_limits.extra_usage`, the server-reported usage-credits spend and cap for the billing period. Its amounts are in minor units of `currency`, which means cents for USD, so Kofi must divide USD values by 100 before displaying dollars.

The block is present when the plan has usage credits. Its fields are `is_enabled`, `monthly_limit`, `used_credits`, `utilization` and an optional `currency`; the three numeric fields can each be `null`. `is_enabled` is `false` while usage credits can't pay for requests, and Kofi adds a notice for that state. `SDKUsageReport`, the structured `/usage` report, is experimental and exported by Agent SDK v0.3.273 and later.